Browsing her home directory, a researcher named Solveig sees work project files mixed with files from her claude.ai login in one folder, and she starts dragging them apart by hand.

By default, Claude Desktop on third-party (3P), the mode that runs on her organization's inference provider, and standard Claude Desktop both write live artifacts, scheduled tasks, and project files to `~/Claude/`. On a device without the migration to Claude Enterprise turned on, each mode lists only its own.

The **Storage folder** setting gives Claude Desktop on 3P a folder of its own. Solveig goes to **Settings > Desktop app** and clicks **Change** next to **Storage folder**. The app copies everything in the current folder to the new location, including the other mode's files, and it leaves the old folder in place. She should expect copies in both locations afterward.